# Warp's path from terminal to agentic development environment: a timeline

Anthropic's case study of Warp, a software startup building on the Claude Platform, traces the product through these stages.

**2021: launch.** Warp arrived when the terminal had gone three or four decades without meaningful investment. Early work went into the terminal's fundamental UI. As language models became readily available, the team added natural-language-to-shell-command translation, a chat assistant panel, and then "agent mode," one of the first command-line agents with direct terminal access for running commands and reading files.

**2024: change of direction.** Warp began turning its flagship terminal into an agentic development environment. The company optimized its own coding agent, the Warp Agent, for complex coding tasks, and built multi-agent workflows and code editing directly into the terminal.

**The arrival of Claude Sonnet 4.** Warp's team saw a step-change in coding capability. Its terminal agent had been good at what the team called "shallow but broad" tasks, such as navigating CLIs and finding the right syntax. With Sonnet 4 it could write code, run tests, review diffs and debug across a codebase.

**The launch of Oz.** Described in the case study as recently launched, Oz is Warp's cloud agent orchestration platform. Users start cloud runs of coding agents, including the Warp Agent and Claude Code, from the terminal. Slack, Linear and GitHub integrations, an API and an SDK can also trigger runs.

**Planned next.** Warp said its next focus was broader support for teams that use multiple agent harnesses, with cross-agent memory. It planned a persistent memory layer for the cloud platform so that agents don't start every task from scratch.